**Multi-repository setup for a Claude Code project**

A Claude Code project that spans many repositories, such as one feature with server, web, mobile, and desktop code, works best with few of them added. Add the one or two repositories that nearly every task touches. Name the others in the project instructions, the text sent to each new thread, so Claude knows where the rest of the code lives. Cloud threads then start small and pull in other repositories only for tasks that need them. Projects are in public beta on Pro, Max, Ultra, Team, and Enterprise plans.